An agent loop on the Claude API whose turns finish generating in well under 5 minutes never lets its cached prefix go cold, and neither does a service with continuous traffic. Each request starts within 5 minutes of the previous one and renews the entry. Paying for a 1-hour cache lifetime here buys nothing except writes billed at 2× base input price. The strictly cheaper choice is the default 5-minute prompt cache TTL (time-to-live), obtained by omitting `ttl` from `cache_control`.